A museum's exhibit-label writer runs on Claude Opus 4.8. Its developer has prompts and tests built around Claude Opus 4.7 and Claude Opus 4.6, and would like one of them to suggest a structure while the labels are being drafted.

That role is the advisor in Claude's advisor tool, a Messages API beta (header `advisor-tool-2026-03-01`); the drafting model is the executor. Claude Opus 4.7 qualifies, since Opus 4.8 and Opus 4.7 can advise each other. Claude Opus 4.6 does not.

```json
{"type": "advisor_20260301", "name": "advisor", "model": "claude-opus-4-7"}
```

Opus 4.8 and Opus 4.7 executors also accept Mythos and Fable 5.2, 5.1 and 5, Opus 5.6, 5.5 and 5, and Sonnet 5.6 and 5.5. Four advisors to avoid with them are `claude-opus-4-6`, `claude-sonnet-5`, `claude-sonnet-4-6` and `claude-haiku-5-5`; each forms an invalid pair that returns a `400 invalid_request_error`.